**Q: Writing long task prompts in Claude Code's agent view is awkward because Enter submits right away. And I just wiped a draft with Ctrl+U. Help?**

Press `Ctrl+Y` to get the draft back. In the dispatch input of agent view (the research-preview `claude agents` screen), it restores the text you last cleared or removed with `Ctrl+K`, `Ctrl+U`, or `Ctrl+W`. Do it before leaving, because that text is gone once agent view exits.

For multi-line prompts, `Shift+Enter` or `Ctrl+J` inserts a newline instead of submitting. For anything longer, `Ctrl+G` opens the prompt in the editor set in `$VISUAL` or `$EDITOR`. When the input is empty, `Tab` lets you browse all subagents; with text present, it applies the highlighted suggestion.